# Briefing: Masjidbox for developers

**What it offers developers.** The Masjidbox plugin in the Claude marketplace is mainly described as a way to find mosques and read their times, but its listing also addresses people who build on the Masjidbox API. Those developers can use the plugin to search the API's documentation from their editor.

**What is included.** Two components come with the plugin. One is called Masjidbox and the other is called Masjidbox Docs. Each of them connects to the same host, mcp.masjidbox.com.

**Who makes it.** The listing names Masjidbox as the maker. The developer tier shown is Verified, which is the tier for plugins whose developers have had their identity verified by Anthropic.

**Where it is filed.** The marketplace places the plugin under two categories. Faith is one, and Reference docs is the other. The pairing matches the two uses that the listing describes: looking up masjid information and searching API docs.

**Summary of the facts.**
- Maker: Masjidbox
- Developer tier: Verified
- Categories: Faith, Reference docs
- Components: Masjidbox, Masjidbox Docs
- Host for both components: mcp.masjidbox.com
- Developer use: searching the Masjidbox API docs from an editor